Terraform is waiting at its confirmation prompt, and the developer of a parking-garage help desk isn't sure what a correct plan looks like. A teammate suggests skipping it all and just switching off the bucket's encryption key.

The bucket is customer-owned storage on Google Cloud, where Enterprise Frontier Safeguards (EFS, in beta) kept a Claude workspace's Sealed Safety Data. The team is at the last step of retiring it: the Anthropic account team has confirmed that Anthropic stopped using the bucket, and a targeted `terraform destroy` removes Anthropic's grants.

The plan has to meet three conditions. It adds nothing, it changes nothing, and every resource it destroys is a `google_storage_bucket_iam_member`. Don't approve a plan that shows anything else.

The teammate's idea wouldn't end Anthropic's access. With the key disabled, the accounts can still list and delete, so the grants themselves have to be removed.